GIS Cloud's Claude marketplace listing illustrates field work and map work with one sample prompt each. For the field it offers: "Create a Mobile Data Collection form for pothole inspections with severity, surface type, and photo fields, then bind it to a new layer so my crew can start collecting today." For the map it offers: "Import this CSV of asset locations, put it on a new layer, and color the points by condition rating."